**Do the AWS and Google Cloud routes each use their own `anthropic-version` value for review notices? I figured every platform had a separate version string.**

No separate value appears in the documented requests. For List Review Notices, the beta endpoint `GET /v1/compliance/review/notices` that lists Anthropic's compliance review notices, the Claude Platform on AWS example and the Google Cloud (Anthropic managed) example both send the same line as the `api.anthropic.com` example:

```bash
-H 'anthropic-version: 2026-10-21'
```

When you adapt a request from one platform to another, that header can be copied unchanged. The parts to rewrite are the URL and the authentication: SigV4 signing with AWS credentials plus an `anthropic-workspace-id` header on AWS, and a gcloud bearer token on Google Cloud.